`tools` and `output_config` must have their JSON keys in unchanged order when a request resumes a stopped Claude turn under Resumable Messages, a Claude API beta feature enabled with `resumption-2026-10-08`. Matching keys and values alone are not enough. Certain JSON libraries and databases rearrange keys, and a resuming request built from the rearranged JSON can return `resumption_request_changed`.